**While looping through my Claude Files API uploads in TypeScript, must I request metadata for each one to get its name and size? Also, is the size in KB?**

An extra request per file isn't needed for those two fields. `filename` and `size_bytes` are present on every item that `client.files.list()` yields, and the same two fields appear on the object from `client.files.retrieveMetadata()`. The unit is bytes, not kilobytes.

```typescript
for await (const f of client.files.list()) {
  console.log(f.filename, f.size_bytes);
}

const meta = await client.files.retrieveMetadata("file_011CNha8iCJcU1wXNR6q4V8w");
console.log(meta.filename, meta.size_bytes);
```

One formatting helper that reads those two fields can therefore handle both kinds of object. Here `client` is an `Anthropic` instance from SDK 0.119.0 or later.